A developer moves a sales-report agent's tools onto his own server, then is surprised that rows printed by a command appear in the conversation history. He expected the output to stay local along with the files.

Claude has to read a tool's result, and in Claude Managed Agents (beta) it runs on Anthropic's side. With either a cloud environment or a self-hosted sandbox, conversation history and tool results go to the Managed Agents service, which Anthropic operates. That is how the model receives the result of each call. Self-hosting the sandbox keeps its files and processes on the worker, the program that executes the calls, but the returned output still travels. The choice of environment also leaves two things unchanged: the compliance coverage of Managed Agents and how long it keeps conversation history.